A developer at a property management company has a tenant-email triage agent whose prompt and tool list live in a notes app. Teammates edit it, and nobody can say what changed last week. Claude Managed Agents, where Anthropic hosts the agent loop and a sandbox for each run, treats the agent and its environment (the sandbox configuration) as version-controlled definitions written as files.

The agent goes in `agents/<name>.md`. Its YAML frontmatter carries `name`, `model`, `tools`, `mcp_servers` and `skills`, and the Markdown body below it is the system prompt. The environment goes in `environments/<name>.yaml`. The `ant` CLI syncs both during setup:

```sh
ant apply agents/tenant-triage.md environments/tenant-triage.yaml
```

This command belongs to setup, outside the code that runs for each incoming email. Because the definitions are ordinary files, a prompt change can be committed like any other edit.